Adopting a Claude model and tuning a route are the two occasions that call for fresh measurements of token spend. Take a team whose translation route is about to run on a different Claude model: the level names may look familiar, yet calibration is specific to each model. The Claude API setting in question is effort, the control over how many tokens go into a response, and the measurement is an effort sweep, in which the same prompt is sent at every level and the tokens and time are compared.